At the start of every job, a home renovation estimator fetches the room measurements through a `get_measurements` tool. It then makes dozens of price lookups, and old tool output is cleared as the session grows. The Python developer worries that the measurements will vanish before the final quote is written.

That risk is real with context editing, the Claude API beta (`context-management-2025-06-27`, called through `client.beta.messages.*`) that removes stale tool results under the strategy `clear_tool_uses_20250919`. Claude Opus 5.6 and Claude Sonnet 5.6 get no warning before tool results are cleared, and the cleared content is not replaced by a summary.

Two safeguards exist for these models. One is to list the tool in `exclude_tools`, which here means naming `get_measurements` while the price lookups remain clearable. The other is to test that the model saves what it needs to memory in time.